The Escape key has a vim-specific job once vim mode is enabled in Claude Code through the Editor mode setting in `/config`. Pressing it switches the input from INSERT mode to NORMAL mode. It does not trigger the `chat:cancel` keybinding action. Vim mode and keybindings operate independently in Claude Code, and mode changes are handled by vim mode at the text input level.